**Which GitHub token does Claude Code use for the PR status in the footer?**

*We have repos on github.com and on a couple of GitHub Enterprise hosts.*

PR status needs a GitHub token, and Claude Code picks one according to the host of the repository's remote:

| Remote host | Accepted tokens |
| :- | :- |
| github.com | `GH_TOKEN`, `GITHUB_TOKEN`, or the token saved by `gh auth login` |
| GitHub Enterprise host set as `GH_HOST` | `GH_ENTERPRISE_TOKEN`, `GITHUB_ENTERPRISE_TOKEN`, or the token saved by `gh auth login --hostname <host>` |
| Any other GitHub host | the token saved by `gh auth login --hostname <host>` only |

So for an Enterprise host that isn't your `GH_HOST`, log in with `gh auth login --hostname <host>`.